**I have to replace `/etc/claude-desktop-ssh` on a host for Claude Desktop SSH remote sessions. How do I create the new folder?**

After reading Anthropic's warning about lost turns, run this as root in a terminal on the host, with your own time limit in place of 60:

```bash
case $(stat -f -c %t /etc) in ef53 | 58465342 | 9123683e | 2fc12fc1) ;; *) echo "these lines are not for this kind of /etc"; false ;; esac &&
mkdir -m 0755 /etc/claude-desktop-ssh.new &&
printf '%s\n' '{"unattendedLimitMinutes": 60}' > /etc/claude-desktop-ssh.new/settings.json &&
chmod 0644 /etc/claude-desktop-ssh.new/settings.json
```

This makes `/etc/claude-desktop-ssh.new` beside the old folder, with a fresh `settings.json`, ready to be swapped in. If `mkdir` says that `/etc/claude-desktop-ssh.new` exists, rename that folder and run the commands again. If the output is `these lines are not for this kind of /etc`, stop there.